Giving every agent its own scoped identity, and enforcing policies both for individual agents and for individual users, is one of the topics Anthropic and Google Cloud teach for Claude agents in production. The tools they list for this job are Agent Identity, Cloud IAM, and Agent Gateway, and the lesson is part of the on-demand webinar "Claude on Google Cloud: Monitoring and Securing Agents at Scale".